**Q: I'm new to Anthropic's claude-for-manufacturing plugin. Which parts of it have rules for coping with gaps in a supplier's bid?**

Two consumers do, and both sets of rules live in the supplier-bid contract (`shared/contracts/supplier-bid.md`) of the plugin in the claude-plugins-official repository. A contract here is a file defining the shape of a record that one skill emits and another consumes. The first consumer is the bid comparison inside the `supplier-quote-request` skill, at step 12, which must handle things like null unit prices, unstated currencies and suppliers who never answered. The second is the `quote-build` skill, for the outside-processing line of a quote, where an awarded bid becomes a priced line. Each consumer has its own table of situations and required behavior.